A volunteer who redesigned a food bank's sign-up form presented his findings to the staff, and nobody remembered them a week later. His slides paraphrased everyone, mixed his opinions with what he saw, and leaned on words like "many."

The research-synthesis skill in the Design plugin, part of Anthropic's anthropics/knowledge-work-plugins repository, offers three tips for synthesizing user research, and each one meets one of his faults:

1. **Include raw quotes.** The skill's reason is that direct participant quotes make insights credible and memorable.
2. **Separate observations from interpretations.** What participants did is recorded apart from what the researcher concludes.
3. **Quantify where possible.** A count is specific where a loose word is vague.

Revising his slides means restoring participants' own words, labeling his conclusions as interpretations, and replacing "many" with the number of people out of the total.